A developer at a recipe-planning website wants visitors to register with the Claude account they already have. She needs each person's name and email address, and she has been guessing what to ask for and what will come back.

Signing in with Claude, a Beta Service on Claude Platform, removes the guessing: it defines a set of scopes, tokens, and claims, which are the values used in sign-in requests and ID tokens. An ID token is the signed token her app receives once the user approves. It carries an account identifier, plus the email address and name if her app requested them. She should build her requests and token handling on those defined values, listed at https://platform.claude.com/docs/en/manage-claude/oauth-apps/sign-in-with-claude-scopes-tokens-and-claims. Parameters and behavior can change during the beta, and the feature might not be suitable for production use.